An online marketplace tags product listings with Claude from an async Python worker that keeps many calls in flight at once. The developer wants that worker to handle the simultaneous load better without rewriting the request code.

The Anthropic Python SDK lets him change the HTTP backend, the library that carries requests. The default is `httpx2`; `aiohttp` can replace it for improved async performance and concurrency. He installs the extra:

```bash
pip install "anthropic[aiohttp]"
```

Then he passes `DefaultAioHttpClient()` as `http_client` and opens the client with `async with`:

```python
import asyncio
from anthropic import AsyncAnthropic, DefaultAioHttpClient


async def main() -> None:
    async with AsyncAnthropic(http_client=DefaultAioHttpClient()) as client:
        message = await client.messages.create(
            max_tokens=1024,
            messages=[{"role": "user", "content": "Tag: oak desk"}],
            model="claude-opus-5-6",
        )
        print(message.content)


asyncio.run(main())
```

The `messages.create` call itself stays as it was.